An accountant preparing month-end figures requested an archived view of holdings for a date picked off the calendar, and the export has been pending ever since.

He chose Asset Balances - Archives, whose `exportFormat` is `ARCHIVED_BALANCES`. According to the tres-report-create skill in the TRES Finance plugin for Claude Code, this report is triggered through `organizationBalance` and requires a commit snapshot that already exists for the target date. If there is no such snapshot, the report stays pending.

For arbitrary dates the skill prefers `HISTORICAL_BALANCE`, also called Time Capsule. That path also runs through `organizationBalance`, using `balanceDate: DateTime` to reconstruct balances at the chosen date. The accountant can get his figures by switching to that report and passing the month-end date as `balanceDate`.